**Q: Order of operations for CMEK on Claude Platform on AWS: send a test request first, or attach the key first?**

Attach the key first. On Claude Platform and Claude Platform on AWS, a customer-managed encryption key (CMEK) attached to a workspace before its first request takes effect with that very request.

The timing changes once a workspace is in use. There, your key can take up to a day to take effect, and whatever gets written during the wait stays under Anthropic's key. That gap is the reason Anthropic recommends a new workspace for CMEK: create it, attach the key, and only then start sending requests.